**Preparing Python to run Claude Fable 5 fallback examples**

Two things must be in place to run Anthropic's live Python examples of falling back from Claude Fable 5 to Opus 4.8. One is the SDK, installed with `pip install -U "anthropic>=0.108.0"`. The other is an `ANTHROPIC_API_KEY` environment variable, set by a shell export or loaded from a `.env` file, which `Anthropic()` picks up:

```python
from dotenv import load_dotenv
from anthropic import Anthropic

load_dotenv()
client = Anthropic()
```

This setup belongs to the Claude Cookbook guide on classifier fallback and billing dated June 9, 2026.